**Delivering the sample Claude Desktop policy to Macs**

Macs that run Cowork (local mode) in a HIPAA-ready Claude Enterprise organization can receive Anthropic's sample Claude Desktop policy as a configuration profile. Each of the four values sits in a `<string>` element, even `false` and `[]`, and the organization's real ID replaces the placeholder:

```xml
<key>forceLoginOrgUUID</key>
<string>xxxxxxxx-xxxx-xxxx-xxxx-xxxxxxxxxxxx</string>
<key>isLocalDevMcpEnabled</key>
<string>false</string>
<key>isDesktopExtensionEnabled</key>
<string>false</string>
<key>otlpContentCapture</key>
<string>[]</string>
```

The profile that holds these keys is installed by a device management tool and targets the preference domain `com.anthropic.claudefordesktop`.